Every morning Tomás, who looks after tooling at a property management company, does the same chores by hand: he picks the Claude agent, points it at a place to run, supplies its logins and types the same opening instruction. He wants those pieces kept together so that the agent can work without him.

Managed Agents, in beta on the Claude API, has an object for this called a deployment. A deployment is a configured instance of an agent. It binds the agent to everything needed to run it autonomously: an environment, credentials, initial events and an optional schedule. Anthropic's example `BetaManagedAgentsDeployment` object carries fields such as `agent`, `environment_id`, `vault_ids`, `initial_events` and `schedule`.

Because the schedule is optional, a deployment can exist without one. If Tomás's deployment is ever paused, `POST /v1/deployments/{deployment_id}/unpause` unpauses it and returns the deployment object.